**Stating whether a tool call has ended (Claude Messages API)**

After a tool result is sent to the Claude Messages API, the tool call is in one of three states. It can remain open (`"running"`, which is available only under certain conditions), or it can end as `"completed"` or as `"failed"`. Ending as `failed` is equivalent to setting `is_error: true` on the result. A caller states which one applies through the optional `status` field of the `tool_result` block, which takes the place of `is_error` because the two may not appear together.

```json
{"type": "tool_result", "tool_use_id": "toolu_02", "content": "File not found", "status": "failed"}
```